"It types twice as fast, so why do tickets take just as long?" asks the developer of a municipal 311 triage agent after swapping in a quicker Claude model. Speed per token and time per task are different quantities on the Claude API. A model with a higher output speed can give that advantage back in two ways: by writing several times as many tokens for the same job, or by taking more calls to get through the agent loop. Either can leave the finished task no sooner than before. To see which is happening, the developer should run both models on an eval, a scored set of sample tickets, and record seconds per completed task along with output tokens and calls per task. The faster model is worth adopting for latency only if whole tickets complete sooner.